**Incident review: one new tool, four symptoms in a Claude API helpdesk bot**

*Background.* A helpdesk bot uses tool use on the Claude API, with prompt caching for long conversations. One release added a `refund_lookup` tool, which the app inserted at the front of the `tools` array whenever a customer mentioned billing.

*Symptom 1: cache hits stopped once billing came up.* Prepending a tool to the array mid-conversation is the likely cause of that kind of cache break. The remedy is to declare `refund_lookup` with `defer_loading: true` from the first request, so that tool search (a tool that loads deferred tools) brings it in inline.

*Symptom 2: the first patch was rejected.* An engineer deferred every tool, and the API answered `At least one tool must have defer_loading=false`. At least one tool has to go without `defer_loading`, and the tool search tool itself must never be deferred.

*Symptom 3: some conversations missed the cache on every request.* The app raised `output_config.effort` on certain turns. Effort level and thinking configuration need to stay constant for the whole life of a cached conversation. A varying `tool_choice` produces the same symptom; keep it stable, or put the `cache_control` breakpoint before the point where it varies.

*Symptom 4: tool selection was off.* Claude called `order_lookup` for refund questions, which points to ambiguous descriptions. Both descriptions said what the tool returned, and neither said when to use it, so the team rewrote them around the situation that each tool serves. A third tool was never called at all. That pattern suggests a name collision or an overly generic schema, so the follow-up items are to scan the tool list for duplicate names and to add `input_examples` that make the intended use concrete.